To dispose of the most recently acquired lots first, a TRES Finance organization uses last-in, first-out, the strategy named LIFO. For a weighted average cost taken across all lots, the strategy is AVG. Disposing of the earliest acquired lots first is first-in, first-out, or FIFO, which the tres-cost-basis skill of the TRES Finance plugin for Claude Code calls the most common method.